Four consequences can follow when a program silently accepts option values that its code needs kept apart: two mutually exclusive features leave an undefined winner, attack surface stays reachable, an enabled feature becomes unusable while its code can still be reached, or a security feature is implicitly disabled. That last case is filed under class 1 (implicit disabling combinations). If an error, a warning or documentation addresses the combination, it is logged as covered and is no finding. These rules govern how the configuration interaction audit in the Claude Security plugin for Claude Code sorts inconsistent combinations by traced consequence.